**A Claude Tag request that was accepted but has not begun running**

Sometimes a request to Claude in Slack creates a session that cannot run yet because it needs capacity. Such a session usually begins without anyone's help in a few minutes. For organizations that run Claude's sessions on their own infrastructure, the session stays queued until that infrastructure launches it. Claude Tag, the Slack app that answers `@Claude` mentions, reports this state with a thread message that opens "Still waiting for available capacity" and goes on to say that the request is queued and will start automatically.